In Java and PHP the setting is `allowedHosts`, in C# and Go it is `AllowedHosts`, and elsewhere it is `allowed_hosts`. For a Claude Managed Agents (beta) cloud sandbox with `limited` networking, this setting can let sandbox code reach `api.anthropic.com`. Reaching the host does not guarantee a successful call. When the setting opens that route and the code calls the Claude API, the Claude API restrictions on limited sandboxes apply, and the API can reject a call even though its host is allowed.